Aisha booked an introductory call with a company her team has never sold to. It has no contract and no open deal, so she half expects her weekly prep to give it only a line or two.

The briefing guide of the weekly-prep-brief skill says otherwise. That skill belongs to the partner-built Common Room plugin in Anthropic's knowledge-work-plugins repository, and its guide tells Claude how deeply to research each meeting according to account type. For a brand new prospect at a first meeting, the guide calls for "Full contact + account — first impressions matter". Claude is to research both the person Aisha will meet and the company they work for at full depth, and the guide's stated reason is that first impressions matter. The lighter Standard and Minimal depths are assigned to routine mid-market calls and small-account check-ins.